Amara built a small internal web app for her consulting firm and never listed it publicly. It joins the firm's own calls without trouble, but the first time a consultant points it at a call hosted by a customer, the join is blocked.

This is Zoom Meeting SDK Web error 4011, named NOT_ALLOW_CROSS_JOIN, or "Cross-account join blocked". The error reference in the Zoom plugin, found in Anthropic's knowledge-work-plugins repository, states the cause: the app isn't published on the Zoom Marketplace and is trying to join meetings outside its account.

Three solutions are listed, and Amara can pick one. She can publish the app on the Zoom Marketplace. She can limit the app to meetings within her own account. Or she can use an OBF token, which the reference also calls an App Privilege Token, for authorization.